**Q: Getting HTTP 400 right after adding `output_config.format` to a Claude Messages request. Where do I look first?**

Look at the schema. Structured outputs make Claude's response follow the JSON schema in `output_config.format`, but some schema features are unsupported, and a schema that contains them gets a 400 error from the Claude API. Remove those features before sending the request again.

While the schema is open, confirm two other preparation steps: each object should have `additionalProperties` set to `false`, and keywords from outside JSON Schema, such as OpenAPI's `nullable`, should be gone. Schemas that arrive from a file, an OpenAPI spec or runtime code all need the same review.